**Q: How are headings and bullets supposed to be formatted in a Clinical Trial Forecast report, and what is the formatting aiming for?**

The report style guide of the clinical-trial-forecast skill, in Anthropic's anthropics/life-sciences repository, keeps heading levels consistent. Report parts are level 2, and each trial or stage subsection is level 3. Labels inside a block are bold run-in text, not headings.

Bullet lists carry one full sentence per item, each on its own line, because lists render only that way and never as an inline " - a - b" run. The guide wants the report short and skimmable, since the reader sometimes reads on a phone. Its stated goal is that "a specialist can read a section in ten minutes and trust every number."